An integration that was built during a beta often keeps sending the old header, and on the Claude API one such case needed no urgent cleanup. As of September 23, 2026, Messages requests still carrying `cache-diagnosis-2026-04-07` behaved as they had earlier. The header could also be dropped, because the opt-in became the `diagnostics` object on the request. The feature concerned is cache diagnostics, which went out of beta that day.